**When Claude Code gives up on resuming after a usage limit**

Sometimes the wait for a claude.ai usage limit ends with the task still stopped. The continuation may be blocked before reaching the model, or the resumed task may keep running into the limit. Another cause is `autoContinueAtUsageLimit` turning off or the reset shifting more than 24 hours out during a wait Claude Code began itself. A `Notification` hook (a shell command) catches these with the matcher `quota_auto_resume_disabled` on v2.1.234 or later. Your own cancellations, through `Esc`, `Ctrl+C` or **Don't continue automatically**, don't trigger it.